Sending a user's answers back to Claude takes more than the answers alone. A TypeScript Claude Agent SDK application also has to return the array of questions it was given, passed through from `input.questions`. Both values go inside `updatedInput` on a result whose `behavior` is `"allow"`. This object is the `PermissionResult` produced by the handler for `AskUserQuestion`, Claude's clarifying-question tool.

```typescript
async function handleAskUserQuestion(input: any): Promise<PermissionResult> {
  const answers: Record<string, string> = {};
  // collect one answer per question here
  return {
    behavior: "allow",
    updatedInput: { questions: input.questions, answers }
  };
}
```